Perplexity, the conversational answer engine, has its infrastructure built on AWS (Amazon Web Services). According to Anthropic's customer story about the company, Perplexity uses AWS in two ways: for core foundational cloud services such as databases and container services, and as the infrastructure for AI development, which it gets through Amazon Bedrock.